**History-management paths to read**

History-management paths are the parts of a Claude API harness that shorten, summarize, reorder or rewrite messages already sent. For preserved thinking, on models such as Claude Fable 5.1 and Claude Haiku 5.5, six are worth reading: sliding windows, keep-last-N, client-side summaries, "micro-compaction" of old tool results, media caps, and context-length recovery after an error. The check compares the conversation as the client sent it, so the API's own threshold compaction and context editing never count as edits.